**Don't copy the old tunnel certificate call into a new service**

Mei is starting a fresh monitoring service for a game studio. Searching the company's repositories for prior art, she finds a helper that reads certificate details from `/v1/organizations/tunnels/{tunnel_id}/certificates/{certificate_id}`, and she is about to paste it into her project.

The helper calls Get Tunnel Certificate, a beta endpoint of the Claude Admin API that retrieves a single certificate on an MCP tunnel. It is deprecated, superseded by `/v1/tunnels` on the Claude API, and will be removed after a migration window.

Because Mei's service is a new integration, it should use `/v1/tunnels`. That also changes the header and the credential: she sends `anthropic-beta: mcp-tunnels-2026-06-22` and authenticates with a WIF token carrying the `workspace:manage_tunnels` scope. The older helper can stay where it already runs during the migration window, with `mcp-tunnels-2026-05-19` and `org:manage_tunnels`.